Cancelling one request for guidance, and nothing else, is possible in Claude Managed Agents (beta; Amazon Bedrock has no advisors). Each consultation with the advisor model has its own thread, and dropping it doesn't break the turn, since the agent gets a generic failure notice and carries on, just as when a consultation fails. Interrupting the whole session has a blunter effect on that thread: it is terminated and its advice never arrives. For the narrow cancellation, send `user.interrupt` carrying the advisor thread's `session_thread_id`.